A call center floor supervisor has two problems on a busy Monday: callers with simple questions are waiting on hold, and the agents already on calls are hunting for the right information. She asks which parts of Humach's product apply to each.

Two functions of Humach's mAI Pilot platform, powered by Claude in Amazon Bedrock, match those problems. The Digital Voice Agent faces the customer. According to the Claude customer case study on Humach, it enables natural language interactions with customers through voice channels and provides quick and accurate responses. Live Agent Assistance faces the employee. It helps human agents by summarizing information and providing relevant knowledge during customer interactions. The distinction for the supervisor is who receives the help: the caller speaks with the Digital Voice Agent, while a person handling the call uses Live Agent Assistance.